# How to get the self-hosted Agent Proxy for Claude Code to start

The self-hosted Agent Proxy is started with `claude self-hosted-agent-proxy run` and reads its settings from environment variables at startup. A first start depends on four things.

1. **Provide the interception CA.** Set `SELF_HOSTED_AGENT_PROXY_CA_FILE` to the path of the PEM file for the interception certificate authority (CA). This setting is required. Without it, `run` exits with status 2 and a message such as `invalid setting: SELF_HOSTED_AGENT_PROXY_CA_FILE: required`.
2. **Place the Agent Proxy key.** `run` sets `SELF_HOSTED_AGENT_PROXY_KEY_FILE` to `/etc/agent-proxy/agent-proxy-key` by default. Set the variable yourself if the key file is somewhere else.
3. **Choose the addresses.** `SELF_HOSTED_AGENT_PROXY_LISTEN_ADDR` defaults to `:8080`, and `SELF_HOSTED_AGENT_PROXY_HEALTH_ADDR`, for the health listener, defaults to `:8081`. Each accepts `host:port` or `:port`, and the two listeners can't share a port.
4. **Set up TLS.** The listener must have TLS unless its address is a loopback IP address. Because `:8080` means every interface, the defaults alone leave you with a proxy that doesn't start.

This example has the listener handle TLS, which takes both the certificate and its private key:

```bash
export SELF_HOSTED_AGENT_PROXY_CA_FILE=/etc/agent-proxy/ca.pem
export SELF_HOSTED_AGENT_PROXY_TLS_CERT_FILE=/etc/agent-proxy/listener.crt
export SELF_HOSTED_AGENT_PROXY_TLS_KEY_FILE=/etc/agent-proxy/listener.key
claude self-hosted-agent-proxy run
```

When a load balancer or another proxy in front terminates TLS, leave out the two listener certificate variables and set `SELF_HOSTED_AGENT_PROXY_TLS_TERMINATED_IN_FRONT` to `true` (its default is `false`). Use one of these two arrangements, never both.